**Two tunnel hosts, one new hostname**

When the tunnel stack runs in more than one place, editing a single cluster or host leaves the job unfinished, because every one needs the same steps. The new hostname must also fall within the proxy's server certificate. A wildcard, which is what the setup component provides, needs no change; for a non-wildcard certificate, renew it with one that includes the hostname too. Argo CD users keep automated sync off throughout. These rules apply to adding an OAuth authorization server route to an MCP tunnel in Claude Enterprise.